**Q:** First time adding a plugin here. How do I get the PR Review Toolkit installed?

**A:** The README for Anthropic's PR Review Toolkit plugin says to install it from your personal marketplace. Run `/plugins`, find the entry named "pr-review-toolkit", and install it. The README writes the steps this way:

```bash
/plugins
# Find "pr-review-toolkit"
# Install
```

Only `/plugins` is a command; the two lines that begin with `#` are comments describing what to do next. As an alternative, the README says that the plugin can be added manually to settings if needed. Installing it gives you the plugin's 6 review agents for pull requests.